**LocalRecording, ChatDemo, CaptionDemo and BreakoutDemo**

LocalRecording, ChatDemo, CaptionDemo and BreakoutDemo are feature examples for the Zoom Meeting SDK for Windows that appear in the partner-built Zoom plugin's Windows Meeting SDK skill. LocalRecording demonstrates local MP4 recording. ChatDemo shows in-meeting chat functionality. CaptionDemo covers closed captions and live transcription, and BreakoutDemo deals with breakout room management.